**We enabled the Compliance API last week. I expected the Activity Feed to fill in our earlier history, but almost nothing older shows up. Is the backfill still running?**

There is no backfill. Recording starts when the Compliance API is first enabled for your organization, and it is not retroactive, so activity from before that moment will not appear later. One category behaves differently, which may explain the few older entries you do see. If your organization is enrolled in Access Transparency, Access Transparency events are recorded even while the Compliance API is off. The feed can therefore contain some of those events dated before you first enabled the API.